**A friend told me the Bulk Edit Listings for Etsy plugin only has a couple of skills, one for prices and one for tags. Is that all of it?**

No, your friend named two of six. Bulk Edit Listings for Etsy, a plugin in the Claude marketplace, includes these skills: bulk-edit-attributes, bulk-edit-prices, bulk-edit-tags, change-shipping-profile, schedule-bulk-edit and undo-bulk-edit. Beyond prices and tags, they cover setting attributes like category, colour, occasion or holiday, moving listings to another delivery profile, timing a bulk change for a chosen day and time, and reversing a bulk edit to restore old prices, tags or materials.